"Can I generate the infrastructure file from my script?" asks the developer of a wedding-seating planner who is connecting a Google Cloud bucket to Claude. For customer-owned storage in Enterprise Frontier Safeguards (EFS, in beta), the answer is no: the Terraform file is downloaded from the Claude Console on both setup routes.

- **Claude Console route:** download the file, apply it, and test the result.
- **Admin API route:** register the bucket through the API, download the file from the Console, apply it, and activate the bucket through the API.

The script can handle registration and activation, with the download as a Console step between them. Applying the file produces the bucket, an `HSM` Cloud KMS key that encrypts it, custom roles, and grants to Anthropic's accounts. The same apply readies the bucket to hold Transcripts and Safety Cases.